**Did we already plan for this?**

Every time Nadia presents customer feedback at her construction software company, the engineering lead asks whether an item is already on the roadmap. She ends up searching Linear live in the meeting while everyone waits.

Claude Cowork can do that comparison before the meeting. Nadia adds a connector for each tool she wants Claude to use, and her feedback synthesis prompt asks Claude to check the themes against the existing plan:

```
flag which map to a Linear roadmap item versus net-new
```

Net-new themes are those with no matching roadmap item. With that instruction, the Voice of Customer brief, a one-page summary of feedback themes for roadmap review, arrives already split in two. One part validates what the team planned, and the other shows what the plan missed.